Every time Hiroshi begins a new interface project for his logistics team, he pastes the same long block of notes into his AI coding agent so that it knows how such projects are put together. He keeps the notes in a text file and sometimes forgets them.

Skills address this habit. A skill is a folder of instructions and resources that an AI coding agent loads when it is relevant. Skills teach the agent to perform specialized tasks, and creating MCP Apps is one such task. MCP Apps are interactive UI applications for the Model Context Protocol (MCP).

For this work Hiroshi can install the `create-mcp-app` skill in an agent that has Skills support, such as Claude Code. When he then asks for an MCP App, the agent recognizes that the skill applies and loads its instructions on its own.